Executors, the models that answer a task and can consult a stronger model through the advisor tool, never made that call in Anthropic's GPQA Diamond runs of October 7, 2026. Claude Haiku 5.5 and Claude Sonnet 5.5 each had a Claude Opus 5.5 advisor available, with no prompt asking for consultations, for two runs per configuration at default effort. Neither model consulted the advisor on any of the 198 questions. Scores were 0.5 points (Claude Haiku 5.5) and 1.0 points (Claude Sonnet 5.5) above the executor alone, both within run-to-run noise.